**Which line of the budget do stored documents hit?**

A product manager for a contract-drafting tool is building a cost sheet. The app will store many templates with Anthropic, refresh its list of them every hour, and attach one or two to each drafting request. She has a blank row for each activity.

Most rows come to zero. These Files API operations are free:

- uploading files
- downloading files
- listing files
- getting file metadata
- deleting files

The charge appears when Claude reads the content. File content used in a Messages request is priced as input tokens. Referencing a template by `file_id` avoids sending it again with each request, but its content is still billed in the requests that use it. Her estimate therefore depends on how long the attached templates are and how many requests include them, and the hourly listing adds nothing.